The plan step opens the six-step enterprise lifecycle for Agent Skills. It identifies workflows that are repetitive, error-prone, or dependent on specialized knowledge, maps them to organizational roles, and determines which are candidates for Skills that Claude can use. The five steps that follow are create and review, test, deploy, monitor, and iterate or deprecate.